**Q: What's the basic argument for why banks and similar firms need AI agents right now?**

Chapter 02 of Anthropic's financial services guide to building autonomous AI agents, titled "Why financial services institutions need AI agents (now)", starts from a squeeze on two sides. Most financial services teams, it argues, are "drowning in manual work" at the same time that customers expect more from them, and the solutions already in place aren't meeting the need. The chapter's point about timing is that the shortfall is not holding steady: the distance between what a team has to deliver and what its current tools let it do keeps widening. The guide adds that this gap is "costing more than just money."